**Thinking blocks can appear after a tool result**

A tool loop on the Claude API should not assume that reasoning arrives only in the first response. In a Claude Cookbook run, Claude Sonnet 5.5 received a weather result and replied with one thinking block and one text block. Another run might contain no new thinking, because with `thinking={"type": "adaptive"}` the model does not always think again. Handle thinking blocks in whichever assistant turn holds them, and replay every earlier block without changes on each follow-up request. This thinking between tool calls is called interleaved thinking.